**Q: I approved three supplier email drafts in Claude for Manufacturing, and now I want to add a fourth vendor to the quote request. I assume my earlier yes doesn't carry over to them?**

That's right. Under the send gate of the plugin's supplier-quote-request skill, a buyer's yes covers only the drafts that were shown, to the suppliers that were shown. It does not stretch to a vendor who joins the list afterwards. The skill tells Claude to give the fourth supplier its own draft and to show you that draft before anything about that supplier is recorded. As with the first three drafts, you send it yourself, since the skill drafts but never sends.